An application that sends a mix of images and text and expects a text reply fits the input and output types of Claude Opus 4.8. Two limits shape such requests. Output on the synchronous Messages API is capped at 128K tokens, which is the model's max output value, and its context window holds 1M tokens.